A summary listing file path, severity, description and suggested fix, with severity marked Error, Warning or Info, is what one sample skill in Anthropic's create-cowork-plugin templates asks Claude to present. Getting there starts with running `git diff --name-only`. Each changed file is then read, compared with the `coding-standards` skill, searched for potential bugs or anti-patterns and checked for security concerns to flag. The instructions belong to `review-changes`, a skill of the `code-quality` example plugin in the knowledge-work-plugins repository.